**Q: One of our developers' laptops had lost its connection to the build server when I removed that server from Claude Desktop's allowed SSH hosts. I assume whatever Claude was doing on the server is dead now, right?**

Don't assume that. If a device isn't connected to the host at the moment it applies an `sshHostAllowlist` that no longer allows the host, Claude Code on that host keeps running, just as it does through any dropped connection. The allowlist is the setting that names the hosts permitted for Claude Desktop's SSH remote sessions. To be certain that the work has ended, stop its processes on the host itself.